A film crew's scheduling helper, built on Claude Managed Agents, looks up location notes through a custom tool. The developer reads the agent's `agent.message` events to draw footnotes under each reply, finds nothing to draw, and suspects that the tool output is malformed.

The output may be fine. In Managed Agents, `agent.message` events don't include citations, so footnotes can't be built from them. Two rules still apply to search result content blocks (`search_result`, text paired with a `source` and a `title`) in Managed Agents. They are accepted only in tool results, and each block should set `citations.enabled` to `true`:

```json
{
  "type": "search_result",
  "source": "kb://location-harbor-pier",
  "title": "Harbor Pier Location Notes",
  "content": [
    {"type": "text", "text": "Generator access is at the north gate."}
  ],
  "citations": {"enabled": true}
}
```

In the Messages API, by contrast, citations appear on the response text blocks that draw on the supplied content.